# Worked example: what carries over when a workflow project changes platform

A team built a contract-review agent on the Claude API using dynamic workflows, the Claude Managed Agents feature that lets an agent write a program to run many agents and combine their output. The team is now considering Claude Platform on AWS and Claude Models on Google Cloud (Anthropic managed), and it works through four checks.

**Check 1: Is the feature offered there?** Yes. Dynamic workflows are supported on all three platforms.

| Platform | Status of dynamic workflows |
| --- | --- |
| Claude API | Beta |
| Claude Platform on AWS | Beta |
| Claude Models on Google Cloud (Anthropic managed) | Beta |

**Check 2: Which API provides it?** One entry covers the three platforms: the Managed Agents API, in beta, for all models. The team keeps building against Managed Agents.

**Check 3: Which beta header is required?** The list of required beta headers for dynamic workflows has a single entry, `managed-agents-2026-04-01`. The team has no additional value to add.

**Check 4: What is the HIPAA status?** Claude Managed Agents is not eligible for HIPAA, and this applies to all of its sub-features. Dynamic workflows and workflow runs (a run is the execution of one workflow) are among those sub-features, so a workload that requires HIPAA eligibility can't use them.

**Result.** Both candidate platforms support the feature at the same beta status as the Claude API. The API to use is Managed Agents, the required header is `managed-agents-2026-04-01`, and the feature is not HIPAA eligible.